**The `budget` field on a Managed Agents session update**

`budget` holds the cost cap of a Claude Managed Agents session (beta). On an update, a non-null `budget` is accepted only when the session currently has one. Two consequences follow. Once a budget has been removed with `"budget": null`, it cannot be added back, so removal is one-way. A session that was created without a budget also cannot gain one later through an update.